**Anatomy of one request to Claude Platform's usage analytics endpoint**

The request below asks the Usage and Cost Analytics API (beta) for one week of hourly token and request counts in a Claude Console organization.

```bash
curl --globoff \
  -H "x-api-key: $ANTHROPIC_API_KEY" \
  -H "anthropic-beta: analytics-usage-cost-2026-08-24" \
  "https://api.anthropic.com/v1/organizations/analytics/usage?starting_at=2026-09-07T00:00:00Z&ending_at=2026-09-14T00:00:00Z&time_bucket_width=1h&order_by=time&order=asc&group_by[]=model&group_by[]=service_tier"
```

**The path.** `/analytics/usage` counts tokens and requests. Its sibling, `/analytics/cost`, reports USD.

**The key.** A Console organization authenticates with an Admin API key or an `org:admin` OAuth token. A Claude Enterprise organization uses a `read:analytics` key instead.

**The beta header.** Every curl request must carry it. The SDKs and the `ant` CLI add it on their own.

**`--globoff`.** curl needs this flag because `group_by[]` has square brackets in its name.

**The two `group_by[]` values.** They break the counts down by model and service tier. A request may name up to five dimensions, and others include `workspace_id`, `api_key_id`, `product` and `actor`. Because this request doesn't group by `workspace_id`, that field is `null` in every row.

**`time_bucket_width=1h`.** The accepted widths are `1m`, `1h` and `1d`, and choosing any of them makes `ending_at` mandatory.

**`order_by=time&order=asc`.** The first parameter turns the rows into a time series, which starts with the newest bucket. The second reverses it so that the oldest hour leads. An hour with no traffic has no row at all, so the series can have gaps.